**`tool_use_id` and `result` in a Managed Agents confirmation**

`tool_use_id` and `result` are the fields that a `user.tool_confirmation` event uses to answer a paused tool call in Claude Managed Agents. The first takes the `id` of the paused event, and the second is `"allow"` or `"deny"`. A Python loop sends it on an `agent.tool_use` or `agent.mcp_tool_use` event whose `evaluated_permission` equals `"ask"`. The `approve()` function is written by the developer and should deny when the run is unattended.

```python
if (event.type == "agent.tool_use" or event.type == "agent.mcp_tool_use") and event.evaluated_permission == "ask":
    client.beta.sessions.events.send(
        session_id=session.id,
        events=[{
            "type": "user.tool_confirmation",
            "tool_use_id": event.id,
            "result": "allow" if approve(event) else "deny",
        }],
    )
```